**Worked example: replacing a refresh token before it expires**

A team runs an app on Linked billing, a feature of the Claude Platform OAuth beta that bills requests to a customer's Claude organization. One customer approved `offline_access` when linking, so the connection between their organization and their user profile has a refresh token. That token is approaching its 1-year expiry, which is a reason to link the customer again.

Since a refresh token exists and the connection is active, a second approval alone isn't the procedure: the team has to unlink first. That creates a gap, because billing through the connection is off from the unlink until the new code exchange succeeds. The team therefore begins by agreeing on a time with someone who holds the Admin or Billing role in the customer's organization.

At that time they work through three steps:

1. The profile shows **Linked**, so they unlink it. They use the row menu under **Linked customers** on the app's **Overview** tab in the Claude Console, which affects only this app. **Unlink** on the User profiles page would have ended the profile's connections to all their apps, including test apps.
2. They send the customer to approve with the existing user profile and the same scope, `offline_access` included.
3. They overwrite the stored `connection_id` and OAuth tokens with the new ones, and the profile shows **Linked** again.

The same steps would apply had the refresh token leaked or been lost, had the code exchange's response been lost, or had the team changed its operator service account while using this customer's OAuth tokens.